A graduate student, Wen, wants Claude to query her lab's instrument data. She has answered a planning tool's questions about her project and asks a colleague what outcomes are possible and what happens after each.

The tool is `build-mcp-server`, the entry skill of Anthropic's `mcp-server-dev` plugin, and it recommends one of four paths for an MCP server:

| Path | What happens next |
|---|---|
| Remote streamable-HTTP | Scaffolded inline |
| MCP app | Handed off to `build-mcp-app` |
| MCPB | Handed off to `build-mcpb` |
| Local stdio prototype | Scaffolded inline, with an MCPB upgrade note |

Two paths stay within the entry skill, and two go to a specialized skill. If Wen is steered to a local stdio prototype, she gets the scaffold along with a note on upgrading to MCPB, which packages a local server with its runtime.